Daniela Amodei, Co-founder and President at Anthropic, said in the October 21, 2026 announcement of the HCLTech partnership that "AI can only be as useful as it is trustworthy." She added that Anthropic builds Claude to give companies the confidence to bring it into their most sensitive and valuable work, and that HCLTech manages those kinds of systems for banks, hospitals, telecom companies and manufacturers.